**Worked example: editing the optional arguments of an organization webhook**

The starting point is the example that the Anthropic Terraform provider (`anthropics/anthropic`) documents for `anthropic_beta_organization_webhook`. It lists two event types, a placeholder HTTPS `url` and a sample `name`:

```terraform
resource "anthropic_beta_organization_webhook" "example_beta_organization_webhook" {
  enabled_events = [
    "user_profile.enforcement_action_opened",
    "user_profile.enforcement_action_resolved",
  ]
  url  = "https://example.com/anthropic-webhooks"
  name = "Enforcement actions"
}
```

**Edit 1: delete the `name` line.** The `name` argument is an optional short label for the endpoint. Removing it from the configuration keeps the current value, so the endpoint is still labelled "Enforcement actions".

**Edit 2: clear the label.** An empty string does this:

```terraform
  name = ""
```

The optional `description` argument, which holds notes about the endpoint, follows the same rule: removal keeps the notes, and `""` clears them.

**Edit 3: add a `betas` list.** This optional List of String names values to send in the `anthropic-beta` header. The example has no such list, yet `webhooks-2026-10-07` is sent anyway, because that value always goes out. Entries in the resource's list are sent in addition to it and to the provider's own `betas`. If this list is all that changed, the resource is updated in place.

**Edit 4: fix a rejected value.** Suppose the API stops accepting one of the listed values. Correct the list and apply with `terraform apply -refresh=false`.